A folder import in Claude Desktop on third-party (3P), where the user imports a folder rather than a zip file, doesn't bring memory or project files. Ending up with only sessions after such an import is the expected result and not an error. The case differs for a zip file, where a sessions-only result is corrected by importing the same file again and clicking **Import as my own**.